A member communications editor at a health plan hears that decision letters will now be drafted with AI. She wonders whether they will read like internal notes, and who is expected to see them.

The tool is the Prior Authorization Review skill, a Claude Code skill in Anthropic's anthropics/healthcare GitHub repository. Its Decision & Notification subskill tells Claude to write notification letters of professional quality, and gives the reason: these letters go to providers and members. The same notes for Claude say to be specific, clear and complete.

For layout, Claude first checks the `prior-auth-review-skill/assets/` folder for a custom template for the decision type and uses it if found, which is where the editor's templates would go. Otherwise it generates a formatted PDF. Every letter must also carry a disclaimer at the top that includes "AI-ASSISTED DRAFT - REVIEW REQUIRED".